Two tools in a board-game design app behave very differently on the same streamed Claude API connection. One takes a city name for themed flavor text and seems instant. The other takes a complete rulebook and leaves the screen still for minutes. The developer wonders whether the second tool is misconfigured.

Both are following the same default. The API buffers tool input one parameter at a time: it emits no `input_json_delta` event (a fragment of tool input) for a parameter until that entire parameter has been generated and validated. The wait therefore shows up with large parameters. An input like `{"location": "Paris"}` is so short that no delay is visible, while a 20K-token parameter leaves a silent gap of several minutes.

Setting `eager_input_streaming: true` on the rulebook tool removes its buffering. That option is suitable only if the client can handle invalid JSON.